**Q: I keep hearing about MCP in Claude Code. What does it actually let me do that Claude Code can't already?**

The Model Context Protocol (MCP) is how Claude Code gets tools beyond the set it ships with. Once connected, Claude can do things like search an issue tracker, run queries against a database, or drive a web browser.

Those extra tools are supplied by MCP servers. A server can be something that runs on your own machine, or it can be a hosted service that you reach at a URL. So if a task needs a capability that the built-in tools don't cover, such as looking through your issue tracker, you connect an MCP server that offers it and Claude Code can then use its tools.